`foreach ($client->models->list() as $model)` looked right to the developer of a wedding seating planner, who wanted to show the available Claude models on a settings screen. The loop ran, yet the thing in `$model` wasn't a model at all.

This is a pitfall of list calls in the Claude API PHP SDK. A list call hands back a page object, and iterating over that object directly with `foreach` yields pages. The individual items sit one level further in. Two methods on the page reach them: `pagingEachItem()` goes through every item, and `getItems()` gives those on the current page only. The settings screen needs all the models, so the fix is one added method call:

```php
foreach ($client->models->list()->pagingEachItem() as $model) {
    echo $model->id, "\n";
}
```